The dashboard line is the last part of the run output when a Claude for Manufacturing skill works on a live dashboard. It reads *Updated* with the URL after an update, *Created* with the URL when the dashboard is new, or the fallback sentence saying the dashboard was not updated. For the Quality Register, a sensitivity line comes after it. An update line looks like this: *Updated **Fairview: Operations Command Center** — `<url>`. Private to you until you share it.*